The Tabs MCP connector, which lets AI assistants like Claude query Tabs data over the Model Context Protocol (MCP), includes five contract tools: `contracts_get`, `contracts_list`, `contracts_billing_term_groups_get`, `contracts_performance_obligations_get` and `contracts_usage_get`. Two tools for commitments, `commitments_get` and `commitments_list`, and one for renewals, `renewals_list`, sit alongside them in the connector's tool list on the Claude marketplace.